**I've seen a claim that Vanta found Claude about 15% better than other models across the board. Is that accurate?**

The figure is narrower than that. It comes from Vanta's own evaluations and applies to one task. Iccha Sethi, Vanta's VP of Engineering, said: "We ran eval tests and comparisons of Claude versus other models, and it outperformed them by approximately 15% for the test remediation use case focused on generating Terraform outputs." Test remediation here means producing fixes for compliance tests that fail on Vanta's trust management platform. So the approximately 15% margin describes generating Terraform outputs for that use case, as Vanta measured it. According to Vanta's case study, this advantage in code generation is what led Vanta to choose Claude for compliance remediation.